`trade-study-report`, a skill in Anthropic's Claude for Manufacturing plugin, consumes the variant manifest produced by the `design-space-explore` skill when one exists. When no such manifest is available, the trade study matrix and its options come from a document or from the conversation instead. A manifest written by hand is also accepted if it carries this setting:

```yaml
cad_backend: none
```

Under the plugin's `shared/contracts/variant-manifest.md` contract, such a manifest is "a valid, complete input, not a fallback."